Whether your "Allow for this session" permission approvals survive branching in Claude Code depends on which process the branch runs in. A fork into a separate process, launched with the `--fork-session` flag, begins with none of them, so you re-approve there. A branch made inside the running process keeps them, since only the transcript being written to changes: the history so far is copied and the process moves on to the copy. That in-process route is the `/branch` command.